A setup checklist at a pet-grooming booking company says, "Pass our HTTP client when you construct the Claude client." The step worked for the Python reminder service, which sets `http_client`. The developer of the Ruby booking backend cannot complete it.

The checklist needs an exception. Replacing the HTTP client at client creation is possible unless you use the Anthropic Ruby SDK. What Ruby provides is a `proxy` option on its constructor, `Anthropic::Client.new`.

For the booking backend, then, the question is what the custom client was meant to do. If it was meant to send traffic through a proxy, the `proxy` option is the setting to use. If it was meant to log or annotate requests, SDK middleware fits: Ruby registers it with `middleware: [first, second]` at client creation, and each middleware forwards the request with `call_next.call(request)`.